**Q: First time trying this! If I install the code-migration skill from Anthropic's Claude Code Migration Kit and the feasibility check says go, Claude just rolls into the migration in that session, right?**

It is told not to. When no migration artifacts exist yet, meaning the `migration/` directory is absent, the skill directs Claude to run `prompts/00-feasibility.md`, produce the report, deliver the verdict and stop. Step 1, creating the map and the rules, must not begin in the same session, even if the verdict is "migrate now". The skill's reason is that the human kicks off each phase, so starting the next one is your move.